**Q: I've run software rollouts before, and in my experience installing the tool is never the hard bit. Getting people to use it is. Does Anthropic see Claude Cowork the same way?**

It does. In its guide "Deploying Claude across your organization," Anthropic opens the chapter on driving Claude Cowork adoption at scale with this claim: "Deploying the technology is the easy part; getting an organization to actually use it is much harder." The chapter then offers a month-by-month framework for scaling use across an organization. It begins with a few champion teams of early adopters in Month 1, runs a pilot with them in Months 2-3, and provisions what they built as department plugins in Months 4-6.